The six in-place attachment kinds of the full `/claude-api hillclimb` eval viewer are `image`, `svg`, `html`, `pdf`, `json` and `text`. An `image` or `svg` is drawn inline. An `html` file runs in a sandboxed, scrollable iframe. A `pdf` opens in the browser's native viewer. Both `json` and `text` appear in a `<pre>` element. Every one of them comes with a Hide/Show toggle. Other kinds appear as a download chip, and the lite report for the same Claude app eval renders no attachments.